The evaluator-optimizer pattern, where one AI system generates content and another evaluates it over repeated cycles, should not be used in three settings named by Anthropic's "Building Effective AI Agents" guide. These are real-time applications that require immediate responses, simple routine tasks such as basic classification, and resource-constrained environments with strict token budgets. Elsewhere the guide notes that the pattern comes with higher token costs.